**Q: My call to Claude's usage report seems to return only part of the period. How do I get the rest?**

The Usage & Cost Admin API returns results in pages, on both `usage_report/messages` and `cost_report`. Each response carries a `has_more` flag. When it is true, send the response's `next_page` value as the `page` parameter of your next request. Stop once `has_more` is false or `next_page` is empty. The Claude Cookbook's Python CSV export examples also cap the loop at 20 pages. Here `url` is the endpoint address, `headers` holds your Admin API key and `params` is your query:

```python
page_count, max_pages, next_page = 0, 20, None
while page_count < max_pages:
    current_params = params.copy()
    if next_page:
        current_params["page"] = next_page
    response = requests.get(url, headers=headers, params=current_params, timeout=30).json()
    page_count += 1
    # process response.get("data", []) here
    if not response.get("has_more", False):
        break
    next_page = response.get("next_page")
    if not next_page:
        break
```